During an upload, a photo-book layout agent on Claude Sonnet 5.5 collects two pieces of text: the customer asks for the beach picture on the cover, and the app itself must report that eight pages remain. A single combined string would be simpler to build, but a notice and the user's words never belong in the same block.

On Claude Sonnet 5.5 and Claude Haiku 5.5, the Claude Messages API request keeps them apart. The customer's words become a `text` block after the last `tool_result`, because these models might ignore a system message right after a tool result as untrusted text. The app's notice goes in a system message following that `user` message:

```json
[
  { "role": "user", "content": [
    { "type": "tool_result", "tool_use_id": "toolu_01", "content": "24 photos imported" },
    { "type": "text", "text": "Put the beach picture on the cover." }
  ] },
  { "role": "system", "content": "Eight pages remain in this book size." }
]
```

Claude Sonnet 5.5 might ignore reminders sent after every tool result, so space them out.